**Session lease in a Claude Code self-hosted environment**

A lease is a runner's hold on a session. After Anthropic's control plane places a session on the environment's queue, a runner with free capacity claims it and takes the lease, clones the repository, and spawns a child Claude Code process that streams events over HTTPS. Each poll from the runner refreshes the lease and doubles as the heartbeat. Once polling stops, the lease lapses after about 60 seconds, and requeuing to another runner can take the server a few minutes, sometimes longer. Self-hosted environments are in public beta on Team and Enterprise plans.